`expires_in` and `refresh_token_expires_in` come back in a Linked billing token refresh response (Claude Platform OAuth, beta). The first gives the lifetime of the customer's access token, and the second gives the lifetime of the refresh token. Add each to the time the refresh request was sent. This Python takes `issued_at` before posting, and `body` is the response JSON:

```python
issued_at = int(time.time())
# ... send the refresh request ...
expires_at = issued_at + body["expires_in"]
refresh_expires_at = issued_at + body["refresh_token_expires_in"]
```